A catering company's bookings team shares a line with three numbers. The owner wants to retire the number from an old advertisement, keep the other two and add a new one. Her developer must pick the removal request carefully.

The Zoom Phone API offers two ways to unassign numbers from a shared line group, and they differ in reach. The partner-built Zoom plugin in anthropics/knowledge-work-plugins lists these operations in its Phone reference:

```
POST   /phone/shared_line_groups/{slgId}/phone_numbers                   assignPhoneNumbersSLG
DELETE /phone/shared_line_groups/{slgId}/phone_numbers                   deletePhoneNumbersSLG
DELETE /phone/shared_line_groups/{slgId}/phone_numbers/{phoneNumberId}   deleteAPhoneNumberSLG
```

`assignPhoneNumbersSLG` assigns phone numbers, so it handles the new one. `deletePhoneNumbersSLG`, a DELETE on that same path, unassigns all of the group's phone numbers and would drop the two she wants to keep. The right call is `deleteAPhoneNumberSLG`, which unassigns just the number given as `phoneNumberId`.